A line reading `PayPal: rate-limited — not included` in a report's Sources block means that a PayPal dispute fetch hit a rate-limit error and was stopped on that first failure, with the rest of the run continuing. The remedy Claude is told to offer is a narrower date window, since PayPal throttles aggressively when the window is wide. This handling, with no silent retrying, is prescribed by the review-reputation skill in Anthropic's Small Business plugin.